**When a prior authorization intake counts as finished**

Nine items must be done before intake is complete. The request needs an ID, and the provider's credentials must be verified. ICD-10 codes require validation with details, and CPT/HCPCS codes require validation through the CMS Fee Schedule. A coverage policy has to be identified, or its absence documented. Every policy criterion needs evaluating and a recommendation must be generated. Finally, the assessment file must be valid JSON, and the audit justification document must include all citations and evidence. These items form the quality checklist for the Intake & Assessment subskill of the Prior Authorization Review skill in anthropics/healthcare.